**Batch processing above roughly 32,000 thinking tokens**

Batch processing is what to use for a Claude API request that involves more than about 32,000 tokens of thinking. Thinking makes responses take longer, and beyond that amount a request can hit timeouts and connection limits. The figure is approximate, and it refers to thinking tokens. It's distinct from the 21,333 `max_tokens` check that some SDKs apply to requests sent without streaming.